A ticket lands on Owen's desk at a ticketing startup: "let customers transfer seats." It says nothing about failed transfers, older app versions or heavy traffic, and he suspects there are gaps he has not spotted.

Phase 3, Clarifying Questions, of the `/feature-dev` workflow is meant to fill in gaps and resolve all ambiguities. The workflow comes from the Feature Development Plugin in Anthropic's `claude-plugins-official` repository. This phase reviews two inputs, the codebase findings and the feature request, and identifies aspects that are underspecified:

- Edge cases
- Error handling
- Integration points
- Backward compatibility
- Performance needs

Owen's worries map onto that list: failed transfers fall under error handling, older app versions under backward compatibility, and heavy traffic under performance needs. In the README's OAuth example, one such question reads "Error handling: How to handle OAuth failures?"